**Receiving Zoom webhooks on a development machine**

Zoom delivers webhooks only to public HTTPS endpoints, so a server on a developer's machine needs a public address during development. The partner-built Zoom plugin's example gets one with ngrok. After `npm install -g ngrok`, the developer launches the app with `node server.js` and, in a separate terminal, runs `ngrok http 3000`. What Zoom's webhook configuration then receives is the ngrok HTTPS URL followed by the `/webhook` path; the example's sample address is `https://abc123.ngrok.io/webhook`.